A 400 error that appears after pointing existing code at Claude Sonnet 5 may come from a leftover parameter in the request. This model rejects requests that set `temperature`, and it does the same for `top_p` and for `top_k`. One of them alone is enough to trigger the failure. The fix for this cause is to remove whichever of those fields the request to `claude-sonnet-5` contains.